Keep-tail compaction alters the standard on-demand compaction loop of the Claude API (beta header `compact-2026-09-04`) at two points. The standard loop submits the entire history for summarizing, while keep-tail submits just the older messages. The standard loop then swaps the full history for the returned message, while keep-tail follows that message with the recent turns it kept. The check on `stop_reason`, the rules for continuing from a summary, and each request made after the swap carry over without modification.